**Q: We run the same work order across two shifts all the time. My understanding is that Claude for Manufacturing's data-consolidate skill won't flag those rows as duplicates. Is that so?**

Yes. For duplicate-key detection (Class 8), the skill defines "unique" as unique at the tab's grain, as set by the contract. The grain is the combination of fields that should identify a single row on that tab. On the `production_output` tab, it is production work order, shift and production day. A work order that appears on two shifts therefore yields two legitimate rows and is not a duplicate. Rows on that tab collide only when work order, shift and production day all match.